Moderators of a multiplayer game community use a Claude API bot that can restart servers, search chat history, look up players and edit maps. Quick questions cost more than expected, and long investigations cost far more.

For an application with tool use, a cost profile read from the code asks three things:

- How many tokens do the tool schemas, the definitions that describe each tool, take up?
- Does every request need every tool? A "who is online?" question may have no use for the map editor.
- How many turns deep does the loop go, and do bulky tool results, such as pages of chat history, accumulate across those turns?

The answers are structural facts that no usage report shows. They point toward input-token hygiene and loop hygiene, both free wins that lower spend without lowering output quality.